By default, a shell command that Claude runs in Claude Code can change any file you can edit and reach any server you can reach. To put operating system limits on those commands, enable Bash sandboxing: type `/sandbox` in Claude Code and pick one of the sandbox modes. Linux and WSL2 machines need two packages installed beforehand. macOS is supported too, while Windows requires WSL2. These limits can catch mistakes, such as a write to the wrong folder, but they don't form a security boundary. To restrict what Claude Code itself can reach, use a container or virtual machine.